One paging loop can serve both the token report and the cost report of a Claude Console organization. It makes an initial request, checks a flag in the response, and if more data remains, passes the returned token along in the following request. The loop ends when the flag turns `false`. In the legacy Usage and Cost API, that flag is `has_more` and the token is `next_page`, and both appear in responses from `/v1/organizations/cost_report` as well as from `/v1/organizations/usage_report/messages`.